**Decision Guide: Adapting a Deck to the Request under the pptx Skill**

The pptx skill in anthropics/skills instructs Claude on building PowerPoint decks, and several of its choices depend on the situation.

**How long is the deck?** If it is short, an introduction and conclusion may be unnecessary. If it is long, dividers between topics may be needed.

**What is it for?** Identify whether the goal is a decision, consensus, a celebration, resolving a disagreement or opening a discussion, and build toward that goal.

**How will it be used?**
- Presented live: count on narration and possibly discussion.
- Sent as a pre-read: the slides must carry the whole narrative themselves.
- Shown to executives in a live meeting: use few words and highly visual slides.
- Aimed at subject-matter experts or read offline: detailed, word-heavy slides are sometimes right.
- Written as an analytical report: lean on charts and tables.

**Which layout suits this slide?** Every slide needs an image, chart, icon or shape, since the skill considers text-only slides forgettable. The options are two columns with text left and illustration right, icon + text rows, a 2x2 or 2x3 grid, and a half-bleed image with content overlaid.

**Did the user ask for a font outside the safe list?** The safe list holds fonts that ship with Office and render true-to-width in the skill's visual QA preview. For any other font, use it where requested, add about 10% slack to its containers, and distrust the preview's text-fit there. Georgia, Trebuchet MS, Impact, Arial Black, Garamond, Consolas and Palatino Linotype are QA-unreliable, and Calibri Light is treated likewise because its substitution varies by environment. With slack, they are fine for titles and accents.